**Broad credential or single-customer credential**

A back end on Claude Platform's Linked billing (beta) picks between two means of charging a customer. It can act with the operator service account's own credential, identifying the customer by naming their user profile. Or it can present a credential that is treated as the operator service account but is confined to billing one customer and lasts no more than 1 hour. That narrower, short-lived credential is the customer's own OAuth access token.